Claude Code ships with a bundled `ripgrep` binary, and file search can break when that binary doesn't run on a given system. The problem shows up in two places: the Search tool stops finding files, and `@file` mentions fail to locate them. If you see either symptom in a running Claude Code session, the bundled binary may be unable to run on your machine. The remedy is to install your platform's own `ripgrep` package and tell Claude Code to use it in place of the bundled copy.